**Which Claude models can I use on the Anthropic managed offering in Google Cloud, and will newer ones show up there?**

At the general availability announcement on October 22, 2026, Claude Models on Google Cloud (Anthropic managed) offered four models: Claude Fable 5.1, Claude Opus 5.5, Claude Sonnet 5.5, and Claude Haiku 5.5. Anthropic said that new models ship on the Anthropic managed offering as they launch, so the four names describe the lineup on that date. Of those models, Claude Opus 5.5 also had Fast Mode, a speed-prioritizing option, generally available to customers of the offering.